**Sandboxing (Claude Code)**

Sandboxing gives Claude Code's Bash tool filesystem and network isolation at the operating system level. It is its own layer, separate from permission rules. A permission rule is a settings entry that allows, asks about, or denies a tool invocation by tool name and argument pattern, whereas sandboxing isolates the Bash tool's filesystem and network access.